**`auto_include_builtin_models` in Claude apps gateway**

`auto_include_builtin_models` is a `gateway.yaml` setting of Claude apps gateway, the self-hosted gateway for Claude Code.

```yaml
auto_include_builtin_models: true
```

With it on, model names are translated per upstream (provider) from a built-in catalog; for Amazon Bedrock, `claude-opus-4-8` maps to `us.anthropic.claude-opus-4-8`, for example. Set it to false and add a `models:` list to expose only specific models. Add a `models` block for provisioned-throughput ARNs, non-US regions, or Opus 5.6 and Sonnet 5.6.